**Was Claude Code at Ramp strictly an engineering tool?**

No, its use went wider. Zack Field, Engineer at Ramp, the financial operations platform, said in Anthropic's customer story: "We're seeing usage across product, design, data teams, and definitely engineering." He singled out the data work: "The data use cases are particularly interesting—allowing team members to interact with our Snowflake data warehouse using natural language instead of writing complex queries." So four groups appear in his account of Claude Code usage, namely product, design, data and engineering, and the use he highlighted was working with Ramp's Snowflake data warehouse in natural language.